**Answer boxes on k12-lesson-differentiation worksheets: what do they look like and how big?**

They are not boxes at all. On the Design pages that Claude builds with the `k12-lesson-differentiation` skill (anthropics/k12-teacher-skills), an answer space is simply white space under its prompt with nothing drawn around it. The skill rules out a border, however faint, along with rounded corners and any fill. Claude sizes the space according to grade level. The skill's two reference points are a 2nd grader, whose answer needs close to three inches, and a 10th grader, whose answer needs at least an inch and a half.